`/celigo-mapping` is one of the slash commands in the Celigo plugin, which is listed in the Claude marketplace. Its job is to build a Celigo field mapping, and the plugin's listing ties it to Mapper 2.0 / Transformation 2.0. The command covers four elements of a mapping: extracts, lookups, conditionals and response mapping.

```
/celigo-mapping
```